**Q: We run the Claude apps gateway and want one upstream reserved for a single team. My understanding is that a group restriction still applies when traffic fails over from another upstream. Correct?**

That's correct. Claude Code 2.1.314 added an optional `groups` list to Claude apps gateway upstreams, the destinations the gateway sends developers' requests to. The list holds groups from your identity provider (IdP). Only developers who belong to a listed IdP group are sent to that upstream, and the rule covers failover too. A developer outside the listed groups is therefore not routed there even when the gateway fails over. Since `groups` is optional, you add it only to the upstreams that you want limited to particular groups.